**Q: What do I type to install Claude Code on my Mac? I tried once, nothing appeared on screen, and I cancelled because it looked frozen.**

Open a terminal and run the native install command, which is the same on macOS, Linux, and WSL:

```bash
curl -fsSL https://claude.ai/install.sh | bash
```

The quiet screen is expected. This command shows no progress while it downloads Claude Code, so let it run until the installer finishes. After that, open a new terminal window and run `claude --version`; a working installation prints a version number. The native install is the recommended way to get the Claude Code terminal CLI, and it updates itself in the background afterward.